`check_jti` is an optional boolean on a Claude API federation issuer (beta) that defaults to true. It sets whether the jwt-bearer exchange enforces single use of the JWT ID (JTI) for that issuer's tokens, which provides replay protection. The setting covers only assertions that carry a `jti` claim. A token without that claim is accepted with no single-use enforcement.

```json
{
  "issuer_url": "https://token.actions.githubusercontent.com",
  "name": "github-actions",
  "check_jti": true
}
```